After a review meeting, a UX designer at a travel startup has one version of a booking sequence and a request to show a few other ways it could go. Redrawing each option by hand in Sketch is the part she would like help with. Sketch's listing on the Claude marketplace says that its MCP server lets users expand and iterate on existing designs with Claude, for example by trying out new directions and generating alternative flows. The starting point is work that already exists, since the server runs locally in the Sketch Mac app with any open document. She opens the booking design in Sketch, presses S to bring up the command bar, types "MCP" and chooses "Start MCP Server".